Each morning a ski resort's content system asks Claude for a long trail-conditions report, which Claude hands to a `publish_report` tool. The developer made the text appear live as it is generated, and the code still publishes whatever arrives the moment the stream ends.

That is unsafe. The live text comes from `eager_input_streaming: true` on the tool in a streamed Claude API request. By default the API buffers and validates each tool parameter before sending it. With the flag set, the API neither validates nor coerces the input, so it may be cut off at `max_tokens` or be invalid JSON. The client must validate the parsed input against the tool's schema first and call `publish_report` only if it passes.

One exception concerns Claude Opus 5.6 and Claude Sonnet 5.6: a tool that also sets `strict: true` is still checked, and its input can arrive all at once at the end.